When a call is ambiguous, a model's judgment may or may not line up with that of the team it works for. Rakuten's Yusuke Kaji said in July 2026 that the match was smoother with Claude Fable 5 than with every earlier Anthropic model and every other model his company had used. Kaji coined his own name for this agreement in judgment: "taste alignment."